**Timeline: what `modernize-brief` does once the brief is written**

In the code-modernization plugin for Claude Code, `/code-modernization:modernize-brief` turns earlier analysis of a legacy system into a phased plan called the Modernization Brief, saved as `analysis/$system/MODERNIZATION_BRIEF.md`. `$system` stands for the system name passed to the command. When the file is complete, the command directs Claude through a short closing sequence.

**Step 1: Refresh the report.** Claude is told to run this script:

```
python3 "${CLAUDE_PLUGIN_ROOT}/scripts/build_report.py" $system
```

The refresh is only a convenience. Should the script fail, or should `python3` be missing, the instruction is to say so in one line and carry on.

**Step 2: Summarize.** Next comes a summary of the brief, presented to the user.

**Step 3: Stop.** The command then has Claude write nothing further until the user explicitly approves, using plan mode if the session supports it. The command calls this pause the human control point and rules that "no objection" is not approval.

**Step 4: Start Phase 1.** After approval, the next step is Phase 1's command. Every phase in the brief carries a `Command:` line naming exactly one build command: `/code-modernization:modernize-transform` for a cross-stack module rewrite, `/code-modernization:modernize-uplift` for a same-stack version bump, or `/code-modernization:modernize-reimagine` for a greenfield rebuild. The one written under Phase 1 is the command to run.